Switching an instruction's role from `system` to `developer` makes no difference when an OpenAI SDK sends it to Claude. Either way the text is kept in full, lifted out of its place in the chat, and merged into the initial system message at the start of the conversation, while any `name` attached to the message is disregarded. Anthropic's OpenAI SDK compatibility layer gives both roles this identical handling, which it calls hoisting.